# Briefing: the ledger.py preflight check in /math-proof:siege

Before its Setup phase, the /math-proof:siege skill in Claude Code's math-proof plugin confirms that it can run its bookkeeping script, scripts/ledger.py, which lives in the skill's own folder.

**Locating the script.** The first form tried is:

```
python3 ${CLAUDE_SKILL_DIR}/scripts/ledger.py
```

When that placeholder was not filled in, so that the path before /scripts does not exist, the next candidate is `${CLAUDE_PLUGIN_ROOT}/skills/siege/scripts/ledger.py`. Should that be unfilled too, the skill directs Claude to Glob for `**/skills/siege/scripts/ledger.py` under ~/.claude and use the absolute path found, choosing the newest when several match. A script path containing spaces is quoted.

**The test.** The script is run once with no further arguments. Success is a line beginning "usage:".

**Wrong path.** If Python starts but reports that it cannot open the script file, the fault lies in the path. Claude resolves it again through the same fallbacks and tries once more. With no ledger.py anywhere, the user is told that the plugin's files are not where expected and to reinstall math-proof from `/plugin`, and the run stops.

**Wrong interpreter name.** If the shell cannot find python3, or anything else comes back that is not the usage line, the skill switches to `python` from then on and reruns the check. The Windows reply that Python "was not found" and can be installed from the Store falls into this case. A second failure ends the run with a message quoting the command and the shell's reply and stating that Python 3.7 or later must be on the PATH as python3 or python.